**Q: I'm building a new workflow on Claude Managed Agents and would love to see the agent think and run tools as it goes, instead of staring at a blank terminal. Can I, and what's the catch?**

Yes, stream the session's events. Streaming delivers every tool call, every partial message, and every state transition as soon as the server emits it, which is what you want while developing a new workflow. In the Python SDK, open the stream before sending your message, so no events are lost:

```python
with client.beta.sessions.events.stream(session.id) as stream:
    client.beta.sessions.events.send(session_id=session.id, events=[...])
    for ev in stream:
        ...
```

The catch is a long-lived SSE (server-sent events) connection, which your process has to hold for the duration of the agent's turn.